# Four Reasonable Guesses That Fail in Claude Managed Agents

Experience with other APIs produces habits that usually transfer well. The following four do not hold in Claude Managed Agents (beta), where an agent is a saved configuration and each session references one.

**"Archiving is the gentle option."** For an agent it is final. After `client.beta.agents.archive`, the agent can be read but not changed, and new sessions can no longer point to it. Nothing reverses this, as there is no unarchive call. Agents also have no `delete`, so there is no second method to weigh against it.

**"New objects come from `create`."** Most do, but session resources are the exception. Python and TypeScript use `client.beta.sessions.resources.add`, and Go uses `client.Beta.Sessions.Resources.Add`.

**"An override keeps what I didn't mention."** When a session overrides the agent's `model`, the agent's `effort` setting is left behind. Compare these two `model` overrides for an agent saved with `effort: "max"`:

```python
{"id": "claude-opus-5-5"}                   # default effort of claude-opus-5-5
{"id": "claude-opus-5-5", "effort": "max"}  # the session runs at max
```

The first session falls to that model's default effort level. The second names the level, and the named level becomes the session's effort.

**"A retired option is ignored."** Fast mode, requested with `speed: "fast"` in the `model` object, has been removed from Opus 4.7 and from Opus 4.8. Sending the setting for either model returns an error, so it has to be taken out of the configuration or paired with a model that supports it.